A legislative aide is drafting a memo on drug deaths and on adolescents who arrive at emergency rooms in mental health crisis. A colleague recalls a public health plugin for Claude that handled vaccination and respiratory figures, but is unsure whether it reaches these subjects. It does in the version of PopHIVE Public Health Data described in its Claude marketplace listing. That version added new datasets in three areas: hospital capacity, injury and overdose deaths, and youth mental health emergency department visits. The second and third are the topics of the aide's memo. They sit alongside the plugin's childhood immunization data, respiratory disease surveillance, wastewater monitoring, Google Health Trends and chronic disease prevalence data.